**Q: Code review request: my Python loop for Claude Managed Agents workflow runs breaks on every stop reason except `requires_action`. Anything wrong?**

One case is missing: `end_turn` while a workflow run (a background execution of an agent-written program, in beta) is still open should keep reading. With `open_runs` holding the runs that haven't ended:

```python
for event in stream:  # the session's event stream
    match event.type:
        case "session.status_idle":
            match event.stop_reason.type:
                case "end_turn":
                    if not open_runs:
                        break
                case "requires_action":
                    pass
                case _:
                    print(f"Session idle: {event.stop_reason.type}")
                    break
        case "session.status_terminated":
            break
```

The catch-all branch only prints and stops, so `budget_reached`, `retries_exhausted`, and `refusal` need your own handling. Be careful with `retries_exhausted`: breaking there can exit the loop even when the server is about to start a new turn by itself.